**What a Team member needs to connect a computer**

A Team plan member who wants a Claude Code cloud session to use a folder on their machine needs macOS or Linux with Claude Desktop v19.28495.0 or later, in a session they started themselves outside a project. The organization has a part too. An Owner must go to claude.ai/admin-settings/claude-code, shown as **Organization settings > Claude Code**, and enable two toggles: **Remote Control** and **Remote tool calling**. One without the other isn't sufficient.